**On Helm I restarted the deployment to serve the cert from the CA that setup added. I assume Docker Compose needs its containers recreated right away too?**

Not as a first move. For a Claude Enterprise MCP tunnel, both paths begin with an `openssl verify` check that must print `OK`, and then they split.

A Helm install runs `kubectl -n mcp-tunnel rollout restart deployment/mcp-tunnel`. A Docker Compose install watches the `mcp-proxy` log for `TLS certificate reloaded`, timed after setup ran. Creating the proxy and tunnel client containers again is the fallback on Compose, used only when that line still hasn't appeared after 2 minutes.

These steps for moving to a new certificate authority (CA) cover research preview tunnels only on release 3.0.0 or later.